Deletion is up to you: the transcript of a session remains until you remove it, because the session is a stateful resource. This holds equally for a session that worked toward an outcome, a rubric-graded end result. Apart from self-hosted Managed Agents under Legacy ZDR, which is the sole exception, Claude Managed Agents (beta) is not eligible for zero data retention, abbreviated ZDR.